**Q: Which activity types cover webhook endpoint edits and removals in Claude's Compliance API?**

Two types in the `GET /v1/compliance/activities` feed cover them. `platform_webhook_endpoint_updated` records that a webhook endpoint's configuration was updated, and `platform_webhook_endpoint_deleted` records that a webhook endpoint was deleted.

Both carry `webhook_endpoint_id`, the tagged endpoint ID (for example "wep_01HX..."), and both have an optional `workspace_id` that may be null. You can select them with the `activity_types[]` query parameter, which cannot be combined with `exclude_activity_types[]`. Rotating an endpoint's signing secret has a type of its own, `platform_webhook_endpoint_secret_updated`, and creation is logged as `platform_webhook_endpoint_created`, so include those types as well to follow creation and secret rotation.